A wedding-planning assistant checks the weather only while couples consider outdoor venues. Once they go indoors, its Python developer deletes the function from the tool list, which invalidates the prompt cache.

Mid-conversation tool changes (beta) withdraw it by name instead. With the Python SDK on the Claude API and `claude-opus-5-6`:

```python
client = anthropic.Anthropic()

response = client.beta.messages.create(
    model="claude-opus-5-6",
    max_tokens=1024,
    betas=["inline-tools-2026-09-15"],
    tools=[{
        "name": "get_weather",
        "description": "Get the current weather for a location.",
        "input_schema": {
            "type": "object",
            "properties": {
                "location": {"type": "string", "description": "City name"},
            },
            "required": ["location"],
        },
    }],
    messages=[
        {"role": "user", "content": "We chose an indoor venue."},
        {"role": "system", "content": [{
            "type": "tool_removal",
            "tool": {"type": "tool_reference", "name": "get_weather"},
        }]},
    ],
)
```

`get_weather` remains declared in `tools`, and the `tool_removal` block in the system message after the user turn withdraws it from there onward. Since `tools` is never edited, earlier turns stay byte-identical and the cache still hits.